`SDKError` is the error code type returned by many methods of the Zoom Meeting SDK for Linux, such as `Join(JoinParam&)`. The Linux reference in the partner-built Zoom plugin (`anthropics/knowledge-work-plugins`) lists eleven codes, one for success and ten for failures:

```
SDKERR_SUCCESS                 Success
SDKERR_INVALID_PARAMETER       Invalid parameter
SDKERR_UNINITIALIZE            SDK not initialized
SDKERR_UNAUTHENTICATION        Not authenticated
SDKERR_NO_PERMISSION           No permission
SDKERR_NO_AUDIODEVICE_ISFOUND  No audio device
SDKERR_NO_VIDEODEVICE_ISFOUND  No video device
SDKERR_INTERNAL_ERROR          Internal error
SDKERR_SERVICE_FAILED          Service failed
SDKERR_MEMORY_FAILED           Memory allocation failed
SDKERR_TOO_FREQUENT_CALL       API called too frequently
```